Requests from the Anthropic C# SDK go to `"https://api.anthropic.com"` unless the application names a different address, because that is the default base URL of `AnthropicClient`. A developer who needs the client pointed elsewhere can do it from outside the program, through the `ANTHROPIC_BASE_URL` environment variable, or from inside it, by assigning the client's `BaseUrl` property.